**Tried every model in the Claude for Outlook menu and they all fail. We're on Vertex AI. Now what?**

On Vertex AI direct, the menu comes from the add-in's built-in model list, so an entry there doesn't show that your project has the model enabled. Confirm that at least one of the menu's models is enabled in the project serving your requests, then select that model in the menu. The same check applies to Bedrock direct, where you look at the account that serves the requests. If traffic goes through an LLM gateway with `gateway_api_format: vertex` or `bedrock`, also verify that the gateway routes that model's ID.